An associate reviewing an employment timeline finds an email that could be central to the claim or could be mere context. She wonders how a close call like that gets ranked, and whether anyone will tell her it was close.

The chronology skill of the litigation-legal plugin in Anthropic's claude-for-legal repository has a rule for borderline entries. Its tiers are 🔴 Key, 🟡 Relevant and ⚪ Background. When an entry sits between 🔴 and 🟡, or between 🟡 and ⚪, the skill tells Claude to tag it at the lower significance and add this marker inline:

```
[SME VERIFY — borderline significance call]
```

The marker signals that counsel's judgment is needed, and that judgment overrides the skill's call. The skill's reasoning is that a chronology that confidently over-tags is less useful than one that surfaces its uncertainty. Her email would appear as 🟡 with the marker, ready for her to promote or leave.